**HTTP-based MCP servers and standard output logging**

An HTTP-based Model Context Protocol (MCP) server can write its logs to standard output (stdout) without harm, since that output doesn't interfere with the HTTP responses the server sends. The rule against writing to stdout belongs to STDIO-based MCP servers, which communicate over standard input and output. There, stdout writes corrupt the JSON-RPC messages and break the server.